Kenji's documentation generator sends Claude a request on Vertex AI, such as "Write a short guide on recursion", and publishes the first piece of the reply. It worked until he enabled Claude's reasoning step. Now the published page shows the model's deliberation instead of the guide.

The cause is that extended thinking, the feature that lets Claude reason before answering, changes the structure of the response. Without it, a user message holding a text block gets back an assistant message holding a text block, so taking the first piece was enough. With extended thinking enabled, the assistant message contains two distinct blocks. A thinking block comes first and holds Claude's reasoning process. A text block follows with the final response. Kenji should change his code to publish the text block rather than assuming that the first block is the answer.